An operations engineer installs the Anthropic Python SDK expecting it to launch a browser and block unwanted websites by itself. He searches the package for both and finds neither.

The SDK's beta browser toolset, `browser_toolset_20260801`, ships no browser driver and no URL policy. What it ships is the abstract class, `BetaAbstractBrowserToolset20260801`, that his own driver subclasses. For a working model to follow, the anthropics/claude-quickstarts repository holds an example driver for the Chrome DevTools Protocol.

The checks are his to write too, and the SDK runs them before a call reaches the driver. His `url_policy` runs on `navigate`, his `file_policy` runs on `file_upload`, and after those his `confirm` callback runs on every call. All three are options passed when the driver instance is built. When `url_policy` is left unset, `navigate` is not checked.